**Claude wraps up early near the context limit**

*My harness compacts context automatically, yet Claude sometimes winds down as the window fills. Fix?*

Consider telling it about the compaction. Anthropic's guidance for current models (Claude 4.6 and later, and Claude Haiku 4.5) notes that Claude might otherwise try to close out its work near the context limit. The advice applies when a harness compacts context or allows saving it to external files, as Claude Code does. Anthropic's sample prompt begins:

```text
Your context window will be automatically compacted as it approaches its limit, allowing
you to continue working indefinitely from where you left off. Therefore, do not stop
tasks early due to token budget concerns. As you approach your token budget limit, save
your current progress and state to memory before the context window refreshes.
```